**How can I see every Claude Enterprise member's cap and where it comes from?**

Call `GET /v1/organizations/spend_limits/effective` in the Spend Limits API, using an Enterprise Admin API key with the `read:spend_limits` scope. It returns a `data` array holding one row per current member, plus a `next_page` cursor. The `source` field names the level that the limit resolved from, and `actor` describes the member:

```json
{
  "data": [
    {
      "scope": { "type": "user", "user_id": "user_01AbCdEfGh" },
      "actor": {
        "type": "user_actor",
        "user_id": "user_01AbCdEfGh",
        "name": "Jane Smith",
        "email_address": "jane@example.com",
        "deleted": false
      },
      "amount": "50000",
      "currency": "USD",
      "period": "monthly",
      "source": { "type": "seat_tier", "seat_tier": "enterprise_standard" },
      "spend_limit_id": "spl_01XyZaBcDeFgHiJkLmNoPq",
      "period_to_date_spend": "31402.5"
    }
  ],
  "next_page": "page_..."
}
```

Jane inherits a $500.00 monthly limit from the `enterprise_standard` seat tier. Her `spend_limit_id` references the configured limit row.